Every month, Adaeze takes screenshots of the interactive budget overview that Claude built for her and pastes them into a document for the finance meeting. The overview is a live artifact, an interactive page that Claude saves on the device, and the screenshots aren't necessary.

Claude Desktop on third-party (3P) can export a live artifact to a file, starting with version 20.3155.0. Adaeze opens the **⋯** menu of the live artifact, chooses **Export**, and picks one of three formats: PDF, HTML or Markdown. For the meeting handout she chooses PDF. If a colleague later asks for the overview as an HTML or Markdown file, she uses the same menu. Her copy of Claude Desktop has to be on 20.3155.0 or a later version for this.